**`workflow_run_open` when archiving a run's thread**

`error.details.error_code: "workflow_run_open"` comes with the 400 that Claude Managed Agents (beta) returns if you archive one of a workflow run's threads while the run is open. These are the session threads that the server creates for the agents a workflow starts. The refusal applies whether the run is running or idle, unless the server has already archived that thread. There is nothing to fix on the client side, because the server archives a run's threads.